Checking whether a copy of a memory is stale can be done by hashing its UTF-8 bytes with SHA-256 on the client and comparing the result with the server's digest. The two match for the same text because the server does not normalize it. A hash computed this way can also be supplied as a `content_sha256` precondition when updating. In the Anthropic Terraform provider, the server's 64-character lowercase hex value is the read-only `content_sha256` attribute of `anthropic_beta_memory`.